**Single-shot `query()` and error results when forking**

A single-shot `query()` call in the Claude Agent SDK first yields an error result and then raises in Python or throws in TypeScript. A call that forks a session therefore belongs inside `try`/`except` or `try`/`catch`. When the failure was an error result, the loop has captured the fork's session ID by the time the exception arrives. Connection or process failures yield no result message.

```python
from claude_agent_sdk import query, ClaudeAgentOptions, ResultMessage


async def fork(session_id):
    forked_id = None
    try:
        async for message in query(
            prompt="Outline an OAuth2 approach",
            options=ClaudeAgentOptions(resume=session_id, fork_session=True, max_turns=5),
        ):
            if isinstance(message, ResultMessage):
                forked_id = message.session_id
    except Exception as error:
        print(f"Session ended with an error: {error}")
    return forked_id
```